**Briefing: the Buildkite plugin in the Claude plugin marketplace**

Buildkite is a plugin with its own entry in the Claude plugin marketplace, at claude.com/marketplace/plugins/buildkite. It supplies skills, and the listing presents them as the official Buildkite skills. The listing's description reads in full: "Official Buildkite skills for Claude Code, Cursor, and other AI coding agents — pipelines, migration, preflight, agent runtime, CLI, and API".

That one sentence says two things about the plugin: who the skills are for and what they cover.

**Intended agents.** Two AI coding agents are named, Claude Code and Cursor. The description then widens the audience to "other AI coding agents", so the skills are not presented as exclusive to Claude Code even though the plugin appears in Claude's marketplace.

**Coverage.** Six areas are given, in this order:

1. Pipelines
2. Migration
3. Preflight
4. Agent runtime
5. CLI, short for command-line interface
6. API, short for application programming interface

**Other details on the listing.** The marketplace entry for Buildkite also carries a link for viewing the plugin's source code and a count of installs. That count stood at 590 when the listing was recorded.